**Q: Keyboard input in the Claude browser demo: what's available, and what does each action need?**

The browser-use-demo in Anthropic's claude-quickstarts repository has three keyboard actions, all shared with computer use. The `type` action types text at the cursor and requires `text`. The `key` action presses a single key or a key combination, and it also requires `text`. The third, `hold_key`, holds a key down for a period of time and requires both `text` and `duration`. All three therefore need `text`, and only `hold_key` needs a second parameter. As with the demo's other browser actions, they are implemented as methods in `browser_use_demo/tools/browser.py` using Playwright's async API.